**Forty customers means forty workspaces if we offer them Enterprise Frontier Safeguards on Claude, correct?**

Not necessarily. One workspace with Enterprise Frontier Safeguards (EFS) on can carry requests from many customers. EFS is switched on at the workspace level, and from then on it applies to every request in that workspace.

Because customers can share a workspace, each request includes the ID of a user profile, an API record that lets Anthropic separate one customer's or application's traffic from the rest. There are cases where traffic goes elsewhere: a customer who holds their own key and bucket has a linked workspace, and customers who aren't eligible for EFS go through a separate workspace with EFS off. Offering EFS to customers is in beta.